Avoiding a duplicate endpoint

Tobias joined a large insurance company three weeks ago and has been asked to add a service that returns policy details. He suspects that another team may have built something similar, but he has no idea what the company already runs. The company tracks its APIs in Treblle.

The Treblle plugin for Claude includes a component for this moment, named api-discovery. According to its description, it will "Check Treblle for APIs and endpoints that already exist before building new ones, and discover what APIs an organization already has." The description says to use it when the user is about to build, add, design or scaffold, which is the point Tobias has reached. Because the check comes before the work starts, he can see whether a matching endpoint exists first. The plugin's access to Treblle is read-only.